After an error that allows a retry, a Claude Managed Agents session stands ready for the orchestration system to pick it up. From there the lifecycle leads to `running`, where the agent works actively. A developer who looks at the session during that interval, between the retryable error and the pickup, sees the status `rescheduling`.